If a mapped Security posture event shows `actor.app_name`, the value came from `actor.service` on the Anthropic Compliance API activity, a mapping reserved for a `system_actor` in Open Cybersecurity Schema Framework (OCSF) 1.6.0. Another event may instead show `http_request.user_agent` (taken from `actor.user_agent`), `src_endpoint.ip` (from `actor.ip_address`), `actor.user.email_addr` (from `actor.email_address`) and `actor.user.uid` (from `actor.user_id`). Those four attributes are populated solely for a `user_actor`.